A support engineer is helping a colleague whose remote tool server keeps refusing the connection. `claude mcp list` shows no missing-variable warning, the variables are set, and she wants evidence of which one Claude Code dropped.

The debug log names it. In the `url` and `headers` of a remote MCP (Model Context Protocol) server, Claude Code reads covered credential variables such as `ANTHROPIC_API_KEY` or `HTTPS_PROXY` as empty, without a warning. When such a variable is referenced there and is also set, Claude Code writes its name in a debug-log line. She starts a session that logs to a file:

```bash
claude --debug-file /tmp/claude-debug.log
```

Then she searches `/tmp/claude-debug.log` for `never expanded toward a remote server`. To pass that credential intentionally, the colleague copies it into a variable with a name of their own and references the new name.